Cost estimates for schema-constrained Claude API requests should allow for a few input tokens that the application never wrote. When structured outputs are used to get JSON that follows a schema, Claude is told how the output must be formatted, and those instructions are not free: they are charged like any system prompt and push input tokens up slightly. The source of the increase is an automatically added system prompt describing the format.